**Q: I'm a new estimator using Claude for Manufacturing. When I say yes at Gate 3, what exactly am I signing off?**

Gate 3 of Chain 1 is the design confirmation, where you check the internal model of the customer's part that `rfq-to-quote` built. The plugin's `approval-gates.md` says your yes covers what was shown at that gate and only that:

- the model, identified by its document reference or by the hand-entered feature list
- the tolerances as they were read
- the datum assumptions, with every inferred datum named
- the operation list
- the answers given to the questions that the model raised